**What are my options for splitting an Agent Skill across files? I'd like to choose a structure before I write anything.**

Anthropic describes three patterns of progressive disclosure, which means that `SKILL.md` (the main instructions file) links to other files and Claude reads them only when the task calls for them:

- **High-level guide with references:** `SKILL.md` holds a quick start and links to fuller material, such as a form filling guide, an API reference and examples.
- **Domain-specific organization:** each subject area gets its own file, such as finance or sales, so Claude avoids loading irrelevant context.
- **Conditional details:** `SKILL.md` shows the basic content and links to advanced content, such as tracked changes in a DOCX Skill.

Whichever you pick, link every file directly from `SKILL.md`, one level deep.